An editor opened from the dock or Start menu doesn't receive the LLM gateway address and credential that you exported for Claude Code in a terminal, because exports reach only that one session and the programs it starts. An LLM gateway is a proxy between Claude Code and the model provider. For `ANTHROPIC_BASE_URL` and the credential variable to persist across new terminals, copy the lines into your shell profile: `~/.zshrc`, `~/.bashrc`, or `$PROFILE` in PowerShell, for example.